Of twelve `ml-*` channels, eleven moved to the research group's runners and one stayed put. Nisha Onyango, who administers Claude for the lab, wants to know what is overriding her change.

In Claude Tag, an environment set through a channel rule (a name-pattern rule) yields to certain other settings. A channel's own **Environment** setting wins over any rule. A public code channel, meaning a Slack channel dedicated to one piece of work, follows the setting of the channel it was started from ahead of any rule as well.

There is one more exception at the broader scopes. If the environment on the workspace or on the **Slack** page is limited to some members or has been deleted, a rule doesn't replace it. Nisha should start with the odd channel's page, under **Sessions** on its **Advanced** tab.